**Why claiming a task is only part of the job**

While writing onboarding notes for a beekeeping-records app, a developer describes the background process that executes the agent's tools as "something that only talks to the queue." A teammate doubts that queue access alone gets a task finished.

The teammate is right. On Claude Models on Google Cloud (Anthropic managed), this process is a self-hosted sandbox worker, and the IAM permission `environments.processWork` covers its handling of work items. Running a session takes further permissions, for example:

| Step | Permission |
| --- | --- |
| Read the session and its events | `sessions.get` |
| Download the agent's skills | `skills.get` |
| Send tool results | `sessions.update` |

These three are examples and should not be treated as the complete list. A missing permission produces an HTTP 403 error from Google Cloud. Granting `roles/claude.user` or `roles/claude.admin` on the project covers everything the worker needs.